A newsletter-writing tool stores streamed blocks in one table keyed by block number. After a long issue pauses and continues, the opening block is overwritten, and a later paragraph begins mid-word.

Both bugs concern how the tool handles Resumable Messages, the Claude API beta (header `resumption-2026-10-08`) that spreads a turn across paused and resumed responses. Every response numbers its blocks from `index` 0, so a block that was at index 1 in the paused stream can return at index 0. The developer should assemble each response's blocks separately.

The broken paragraph comes from dropping deltas marked `"replayed": true`, which repeat output the paused response already returned. Blocks are built from every delta, replayed ones included: "An ind" plus "ex speeds up" gives the full text. Skipping replayed deltas applies to the display, when that output was already shown.